`awss3/claude` is an S3 exporter entry in an OpenTelemetry Collector configuration that uploads logs from Claude Desktop on third-party (3P) to an S3 bucket:

```yaml
exporters:
  awss3/claude:
    s3uploader:
      region: <region>
      s3_bucket: <bucket-name>
      s3_prefix: desktop
      unique_key_func_name: uuidv7  # no two files get the same name
    marshaler: otlp_json
service:
  pipelines:
    logs:
      receivers: [otlp]
      exporters: [awss3/claude]  # plus your existing exporters
```

Fill in the region and bucket name, and keep your existing exporters in the list. The collector needs credentials that can write to the bucket. Let only the people who analyze the files read it.